**Saw `policy_violation_investigation` as a reason code in our Compliance API Activity Feed. I assume that's just another way of saying a reviewer looked at a message?**

That code refers to preservation, meaning Anthropic kept the content beyond the standard retention window. Access Transparency, the audit record of Anthropic's access to your data, has two `reason_code` values for preserved content. With `policy_violation_investigation`, the content was preserved in the course of a Trust and Safety investigation into a policy violation. With `csae_report`, it was preserved as evidence supporting a child safety (CSAE) report. The codes for viewed content are the other pair, `safety_review` and `incident_response`.